Enterprise pricing for the Claude API can include custom rate limits, volume discounts, dedicated support and custom terms. To discuss it, email sales@anthropic.com or contact sales from the Claude Console. Volume discounts are not guaranteed: they might be available to high-volume users and are negotiated case by case. Academic and research discounts might be available too. Standard usage tiers pay the published model prices.